**The less disruptive way to replace the account that bills customers**

How many customers must redo their link depends on how the billing account of a Linked billing app (beta, Claude Platform OAuth) gets replaced. If a different account is selected, only customers whose OAuth tokens are in use link again, and the new account can go on billing, provided operator-only authentication hasn't been turned off. If the account is archived, all billing as the app stops until a replacement is chosen, and each customer has to be unlinked and then link again. The account in question is the operator service account.